The `reader` is one of three tiers in the security table of the GL Reconciler managed-agent template, part of Anthropic's anthropics/financial-services repository; the other two are the orchestrator and the `resolver`. Of the three, only the `reader` touches untrusted documents such as counterparty and custodian statements. Its tools are limited to `Read` and `Grep`, and it has no connectors.